In the Claude marketplace, the "Verified" developer tier marks plugins whose developers have had their identity verified by Anthropic. One plugin carrying that tier is credited to Janardhan Pollle, who is named as its maker. It is a Model Context Protocol (MCP) server for shadcn/ui components, and it appears on claude.com under the name Shadcn UI.